**Q: How do I pull an old provisioned skill from everyone's Claude account?**

As an owner of a Claude Team or Enterprise organization, go to Organization settings > Plugins & skills and open the "Inventory" tab, which lists all skills provisioned for your organization. Set **Source** to "Your organization" and **Type** to "Skills" to narrow the list, or search for the skill by name. Then click the menu button at the end of its row and select "Remove from library." Once it's removed, the skill no longer appears in users' skills lists in Customize > Skills. Only owners can remove organization-wide skills.